**Self-test: true or false on Claude data retention arrangements**

Five statements follow, each with its answer. ZDR stands for zero data retention, under which prompts and responses are not stored at rest after the response is returned, except to comply with law or combat misuse. HIPAA readiness is a different arrangement, in which data can be retained with safeguards for protected health information.

**1. For Claude on Amazon Bedrock, Anthropic's retention policy is the one to consult.**
False. The cloud provider is the data processor on Amazon Bedrock, and also on Claude Models on Google Cloud (Google managed). Look for the equivalent controls in those platforms' data retention and compliance policies.

**2. HIPAA readiness can be had on Claude Platform on AWS.**
True. Claude Platform on AWS is distinct from Amazon Bedrock, and HIPAA readiness is offered on it, subject to the requirements documented for HIPAA readiness on that platform.

**3. Claude for Excel supports ZDR.**
False. It is not ZDR-eligible at present.

**4. Using Claude Code through Claude Enterprise is enough to be covered by ZDR.**
False. The relevant offering is ZDR for Claude Code on Claude Enterprise, which is separate from the Legacy ZDR arrangement for the Claude API. Coverage exists when Anthropic has enabled that offering for the organization.

**5. When Claude Code is covered by ZDR, its usage statistics can still be retained.**
True, under one condition. If metrics logging is enabled in Claude Code, productivity data, of which usage statistics are an example, is exempt from ZDR and may be kept.